"Validate the judge against known answers" is the third step of the Claude Code Migration Kit's 00b judge-setup prompt. The judge, a harness comparing original and ported code, first runs in full against the original code and must pass clean; any failure there is a bug in the judge, "because the spec passes its own spec." It then runs against deliberately broken original code, with a handful of behaviors mutated by hand: a flipped comparison, a dropped error path, a changed output format. The judge must fail on each. Claude reports N/N passing on the original and one caught failure per injected mutation.